Before constructing a Messages request for Claude in C#, look at the path the call takes on the client. In the Anthropic C# SDK, a call to a beta endpoint goes through `client.Beta.Messages.*`, and its request object has to come from the `Anthropic.Models.Beta.Messages` namespace. A non-beta call goes through `client.Messages.*` and takes its request object from `Anthropic.Models.Messages`. The class name gives no hint about which one is in scope, because both namespaces call it `MessageCreateParams`.

```csharp
// File that calls client.Beta.Messages.*
using Anthropic.Models.Beta.Messages;

// File that calls client.Messages.* uses this line instead:
// using Anthropic.Models.Messages;
```